**Units for `max_wait_seconds`? Can I pass 0 or 2.5?** Wait tool, async tools, Claude Messages API.

It takes whole seconds: an integer from `1` to `86400`, so neither 0 nor 2.5 is in range. The optional property sets the longest that a single wait can last. Ten minutes looks like this:

```json
{ "type": "wait_20261101", "name": "wait", "max_wait_seconds": 600 }
```

The API passes the number on to Claude and does nothing else with it. It keeps no connection open during a wait and measures no timeout. The waiting happens in your application, which leaves the `wait` call unanswered for a while, so your code has to apply the limit. Async tools work on Claude Opus 4.8 and newer models, and older ones return a 400 error.